The `/ip-legal:fto-triage` skill in Anthropic's claude-for-legal ip-legal plugin tells non-lawyer users what kind of professional to look for after a freedom-to-operate triage. It says that US patent work requires a registered patent attorney or patent agent, and it cautions that not every lawyer is registered. A directory is maintained by the USPTO Office of Enrollment and Discipline. Users dealing with other jurisdictions are pointed to the register of the relevant patent office, with the EPO and the UK IPO given as examples.